**Decision guide: can the Step 3 review pass be skipped?**

Step 3 of the Claude Code Migration Kit includes a pass in which two adversarial reviewers examine each translated file. The kit's run notes say a production run must not skip it, and Run 1 (toml 0.10.2, Python to TypeScript) shows what happens when it is dropped.

**What Run 1 did.** For budget reasons it omitted the pass and relied on the implementer, in-loop tsc and the parity check against the Python original. The run's reviewers were the 2 skeptics, who worked in separate contexts on disjoint batches. The other agents were 1 inventory proposer, 1 fix agent, 2 bakeoff translators, 1 diff inspector and 3 implementers, and the total was roughly 1.1M subagent tokens.

**What followed.** Five files were translated against the amended rulebook. tsc then reported exactly 2 cross-file errors: a type alias had been duplicated, and a callback signature was narrower than the duck typing of the Python code. Both were fixed in one referee round. The cross-file type conflict that reviewers would have caught had landed in the compile step instead.

**What that costs.**
- With tsc, catching the conflict at compile time was cheap, a matter of seconds.
- In a cargo-class target, the notes say, the same miss is expensive.

**How far the evidence reaches.** The notes call this deviation the run's strongest evidence that the review stage earns its cost, because it produced the precise failure class the stage exists to prevent. They also state a limitation. Since tsc is a cheap referee, Run 1 exercised Step 4 only as dissolved into Step 3. The artifacts are available for inspection in `examples/run1-toml/`.